**Q: One of my employees shows a whole list of pay rates in QuickBooks Payroll. How is Claude supposed to handle that when preparing payroll?**

Anthropic's small-business plugin covers this case in its payroll-prep skill, which gets payroll ready for the owner to approve. The skill notes that in QuickBooks Payroll one person can carry many pay rates, with zero hours on most of them. A rate appearing on someone's record therefore doesn't show that any hours were worked at it. The instruction to Claude is not to read a pay rate without checking the hours against it. The skill separately tells Claude never to guess a rate, so an unclear one is not settled by assumption.